# Setting up a new Rust project for typed Claude responses

These steps produce a program that turns a shipping notice into a struct, using JSON outputs (the structured outputs feature that makes Claude's response follow a schema), the Claude Rust SDK and Claude Opus 5.6.

**1. Add the crates.**

```text
cargo add anthropic schemars serde --features anthropic/schemars,serde/derive
```

The `schemars` crate provides the `JsonSchema` derive, and `serde` provides `Deserialize`. The command also turns on the `schemars` feature of `anthropic` and the `derive` feature of `serde`.

**2. Give every value its own field.** A `HashMap<String, String>` of shipment details looks convenient, but a map lists no keys, so Claude has none to fill. Spell out `carrier`, `tracking_code` and `signature_needed`.

**3. Build the request and parse.**

```rust
use anthropic::{
    Client,
    types::messages::{MessageCreateParams, MessageParam, Model},
};
use schemars::JsonSchema;
use serde::Deserialize;

#[derive(Debug, Deserialize, JsonSchema)]
struct Shipment {
    carrier: String,
    tracking_code: String,
    signature_needed: bool,
}

#[tokio::main]
async fn main() -> anthropic::Result<()> {
    let client = Client::from_env()?;
    let question = MessageParam::user(
        "Extract the shipment: sent with FastPost, code FP-2291, sign on delivery.",
    );
    let params = MessageCreateParams::builder()
        .model(Model::ClaudeOpus5_6)
        .max_tokens(1024)
        .messages([question])
        .build();
    let response = client.messages().parse::<Shipment>(params).await?;
    println!("{:?}", response.parsed_output?);
    Ok(())
}
```

The sequence is derive, build, `parse::<Shipment>(params).await?`, and finally `response.parsed_output?` for the deserialized value.

**4. Handle early endings.** Before this program feeds a real system, it needs to check the stop reason, because a refusal or the token limit can end Claude's response before the JSON is complete.